**Internal Application Load Balancer in front of Claude apps gateway**

An internal Application Load Balancer gives Claude apps gateway on Cloud Run a privately resolvable hostname. Provision it with an internal DNS name and a certificate, then put that hostname in `listen.public_url` in `gateway.yaml`. Leave Cloud Run ingress at `internal`, which already accepts traffic from internal Application Load Balancers. `internal-and-cloud-load-balancing` isn't needed: it adds external Application Load Balancers, and the gateway's `/login` private-network check rejects their public addresses.